**Q: My totalVI model finished training on CITE-seq data. How do I get clusters and a UMAP that reflect both the genes and the surface proteins?**

Use the joint RNA-protein latent space, which `model.get_latent_representation()` returns from the trained model. The totalVI reference in the scvi-tools skill of Anthropic's Bio-Research plugin saves it in `adata.obsm["X_totalVI"]`. It then builds neighbors from that representation with scanpy (`sc`), computes the UMAP, and runs Leiden clustering at resolution 1.0:

```python
adata.obsm["X_totalVI"] = model.get_latent_representation()

sc.pp.neighbors(adata, use_rep="X_totalVI")
sc.tl.umap(adata)
sc.tl.leiden(adata, resolution=1.0)

sc.pl.umap(adata, color=['leiden', 'batch'])
```

The argument `use_rep="X_totalVI"` directs the neighbor calculation to the stored latent space. The closing plot colors the cells by cluster and by batch.